**Q: Any real numbers on how much faster message threads is?**

Anthropic gave one figure in its November 2, 2026 announcement of message threads, the Messages API feature that lets agents send only what is new each turn. With message threads on by default for most Claude Code users, requests with 500k to 1M tokens saw median time to first token (TTFT) drop by about 35%. TTFT is the wait before Claude starts responding. The figure is Anthropic's own, it is a median, and it applies to requests in that 500k to 1M token range, so it should not be read as the gain for every request size.